An empty string is how the Anthropic Go SDK signals that a response from `client.Messages.New` has no container. A program preparing a follow-up request with Agent Skills should set the container id only when there is one to set; otherwise the `ID` in `OfContainers` stays unset. The value to test for `""` is `response.Container.ID`.

```go
next.Container = anthropic.MessageCreateParamsContainerUnion{
    OfContainers: &anthropic.ContainerParams{Skills: skills},
}
if id := response.Container.ID; id != "" {
    next.Container.OfContainers.ID = anthropic.String(id)
}
```